Models that offer only manual extended thinking cannot get automatic thinking between tool calls, because the automatic form belongs to adaptive thinking. Claude Haiku 4.5, Claude Opus 4.5 (deprecated on Anthropic-operated platforms) and Claude Sonnet 4.5 (retired except on Amazon Bedrock's `bedrock-runtime`) are in that group. For them, the Claude API enables interleaved thinking through a beta header sent alongside `thinking: {"type": "enabled"}`. Claude Sonnet 4.6 accepts the header too, though it is deprecated on that model. Its value is `interleaved-thinking-2025-05-14`.